**Q: Which shared guardrails live in a Claude for Legal plugin's CLAUDE.md?**

The contributing guide for anthropics/claude-for-legal names seven guardrails when it describes `<plugin>/CLAUDE.md`, the file that serves as a plugin's wide safety net:

- "Scaffolding, not blinders"
- source-tag discipline
- "verify user-stated legal facts"
- premise verification
- a destination check
- a cross-skill severity floor
- a pre-flight citation banner

These operate at the plugin level, and the same file also contains the practice profile. They are distinct from the step-by-step instructions for an individual skill, which go in `<plugin>/skills/<skill>/SKILL.md`. The guide intends the guardrails to catch whatever a skill's own text missed.